**Our setup call to the Claude Tag API came back with an error code beginning `slack_channel_set_up_`. I assume nothing was created and I'm starting from zero?**

Not quite. A code with the `slack_channel_set_up_` prefix means the Slack channel was set up in Claude Tag, but the settings you sent with it weren't saved. Fix the values in `settings` and send the request again.

Repeating `POST /slack_channels` is safe: when a channel is already set up, the request applies your settings and returns the same channel. While correcting the body, keep in mind that `instructions` can hold up to 8,192 characters and that some values aren't available in every channel or organization. The code appears in `error.details.error_code`. The Claude Tag API is in beta and available on a Claude Enterprise plan.